A 403 response from HubSpot's social endpoints is Claude's cue to tell the user that campaign staging needs Marketing Hub Professional and to offer a scheduling CSV as the alternative. When the user's plan is simply uncertain, the way to check is to call `GET /crm/v3/objects/companies?limit=1` and read the account's `subscriptionType`. Both steps make up the tier check in the social-content-engine skill, part of Anthropic's Small Business plugin.